Yuki has finished a small weather tool and opens Claude for Desktop expecting to see some sign of it. The interface shows nothing related to connected tools, and she begins to suspect a broken installation.

One explanation is built into the app: Claude for Desktop displays its MCP UI elements only when at least one MCP server is properly configured. An MCP (Model Context Protocol) server is a program that offers capabilities such as tools to the app. Servers are added in `claude_desktop_config.json`, under a key called `mcpServers`. For a compiled Go server on macOS or Linux, the entry looks like this:

```json
{
  "mcpServers": {
    "weather": {
      "command": "/ABSOLUTE/PATH/TO/PARENT/FOLDER/weather/weather"
    }
  }
}
```

Yuki should check that her entry sits inside `mcpServers` and uses an absolute path. After that she saves the file and restarts Claude for Desktop, which should be on its latest version.